# Decision guide: which credentials list a workspace's rate limits?

The beta List Workspace Rate Limits endpoint of the Claude API (GET `/v1/organizations/workspaces/{workspace_id}/rate_limits`) reports the rate limits set for one workspace. Three platforms serve it, each with its own base URL and its own way of authenticating, so the platform you are on decides both.

| Platform | Hostname | Authentication |
|---|---|---|
| Anthropic's API host | `api.anthropic.com` | `Authorization: Bearer $ANTHROPIC_API_KEY` |
| Claude Platform on AWS | `aws-external-anthropic.$AWS_REGION.api.aws` | AWS SigV4 request signing |
| Google Cloud (Anthropic managed) | `claude.googleapis.com` | Bearer token from gcloud application default credentials |

**If you call `api.anthropic.com`,** send your Anthropic API key as the bearer token.

**If you use Claude Platform on AWS,** have curl sign the request with `--aws-sigv4 "aws:amz:$AWS_REGION:aws-external-anthropic"` and `--user "$AWS_ACCESS_KEY_ID:$AWS_SECRET_ACCESS_KEY"`. The reference request also includes `x-amz-security-token: $AWS_SESSION_TOKEN` and `anthropic-workspace-id: $ANTHROPIC_AWS_WORKSPACE_ID`.

**If you use Google Cloud (Anthropic managed),** leave the Anthropic API key out and let gcloud print the access token. The URL names your Google Cloud project ahead of the endpoint path:

```bash
curl https://claude.googleapis.com/v1/projects/$ANTHROPIC_GOOGLE_CLOUD_PROJECT/locations/global/claudeOrganization/invoke/v1/organizations/workspaces/$WORKSPACE_ID/rate_limits \
    -H 'anthropic-version: 2026-10-21' \
    -H "Authorization: Bearer $(gcloud auth application-default print-access-token)"
```

A second choice concerns what comes back. The default response covers only groups with a workspace-level override. Setting the query parameter `include_inherited=true` also lists the values that the workspace inherits from its organization, and each value's `source` field marks it as `workspace` or `organization`.